`ib-check-deck` is an investment banking presentation quality checker included in the Pitch Agent plugin on the Claude marketplace. It reviews a pitch deck or a client-ready presentation. According to the listing, its checks include number consistency across slides, data-narrative alignment (whether the data and the written story agree) and language polish.